The AWS region that a Claude Platform on AWS workspace is bound to decides two things: which gateway endpoint you call, and where AWS-side resources such as IAM, CloudTrail, and billing are scoped. It does not pin the location of model inference. Fixing inference to a geography takes either the `inference_geo` parameter on each request (Claude 4.6 and later models) or a default configured on the workspace.